Claude Code avoids deleting a plugin's saved options, secrets and data while some settings entry might still turn that plugin back on, because they would then be lost. During an uninstall, it takes the entry out of `enabledPlugins` and re-reads the settings files for that scope. Should the plugin still be on, or a relevant file be unreadable or uncheckable, the uninstall stops with everything left in place. Both `claude plugin uninstall` and **Uninstall** in the `/plugin` **Installed** tab report this with a message that starts `"<plugin>" was not uninstalled:`.